**Q: Do I need Poptin to use Email Design & Copy - Automations.app?**

You don't. The Email Design & Copy - Automations.app plugin in the Claude marketplace has two stated modes of use. One is preparing custom HTML for Poptin, which the plugin can package as a Poptin Campaign import. The other is using the pack by itself for standalone email design and copy drafts. In the listing's own words: "Prepare custom HTML for Poptin, or use the pack for standalone design and copy drafts." Someone who only wants a designed email or a draft of the wording can take the standalone route and skip the Poptin step.